**Q: Once a token for an MCP server is stored in a vault, how does it get matched to the right server? Do I write code to attach it?**

No attachment code is needed. In Claude Managed Agents (beta, header `managed-agents-2026-04-01`), every MCP credential is keyed by an `mcp_server_url`. When the agent connects to a server at that URL while the session is running, the token is injected automatically.

MCP credentials are one of the two categories that a vault, an end user's credential collection, supports. They come in three types: `mcp_oauth`, `static_bearer` and `wag`. The second category has one type, `environment_variable`, which is keyed by `secret_name` instead of a URL and serves tools that authenticate through an environment variable.